"Give me the agent loop and tool execution already built, but let me operate the process they run in." A developer making this request wants more help than the Messages API offers, since on that path the loop is the developer's to write. The same developer wants to keep more than Claude Managed Agents leaves them, since Anthropic hosts the runtime there. The in-between option for building with Claude that fits the request is the Claude Agent SDK.